Consider an application that calls an eligible Claude Messages API feature and then hands the result to a tool run by another company. Legacy zero data retention (Legacy ZDR) applies to the Claude API call, but it does not cover the data that the outside tool processes. That company may offer something comparable, and reviewing its data handling practices is how to find out. Anthropic's name for this excluded category of outside websites, tools, and similar services is third-party integrations.